A row 11 mismatch tells you that your SIEM store lacks an attestation as Failed (`control_failed`) for a control in the Compliance API's daily Security posture check. You wait 15 days for the Activity Feed to deliver something, counted from the first run that shows the `failed` `status`. Row 10, where the response shows an attestation with no matching activity, counts from `attested_at` instead. Your first run for the organization stores the placeholder without waiting.